**`deploy.py` and `run_now.py`**

`deploy.py` in the Sentry triage quickstart (`anthropics/claude-quickstarts`) reads the three resource IDs from `claude-lock.json`, creates the scheduled Claude Managed Agents deployment, and appends `CLAUDE_DEPLOYMENT_ID` to `.env`. `run_now.py` streams a manual run and downloads `TRIAGE_REPORT.md` to `reports/<session_id>/`.

```bash
uv run python deploy.py
uv run python run_now.py
```

Later changes to the prompt or model are made in `agents/sentry-triage.md`. Re-running `./agents/setup.sh` afterwards publishes the change and re-pins the deployment to the new agent version.